Reproducing the original environment for a LangChain agent that combines Claude, Voyage AI embeddings and Pinecone retrieval means matching both the interpreter and the package pins. The interpreter was Python 3.10.12, and a single notebook command fixed every library version:

```
%pip install -qU langchain==0.1.11 langchain-core==0.1.30 langchain-community==0.0.27 langchain-anthropic==0.1.4 langchainhub==0.1.15 anthropic==0.19.1 voyageai==0.2.1 pinecone-client==3.1.0 datasets==2.16.1
```

These are the versions used on March 14, 2024 by James Briggs's "Claude RAG agents with LangChain v1" in the Claude Cookbook.